# Code review: the `session` block of a Claude apps gateway config

In `gateway.yaml`, the `session` block shapes the bearer tokens that the Claude apps gateway mints after a developer signs in. The change under review is for a team whose identity provider (IdP) does not offer `offline_access`.

```yaml
session:
  jwt_secret: my-team-secret
```

**Comment 1: the secret is too weak.** `jwt_secret` is required and signs the gateway's HS256 tokens. It needs at least 32 bytes of entropy. Generate a value with `openssl rand -base64 32`, and reference it with `${VAR}` or `${file:/path}` so that it is not written in the file.

**Comment 2: the default lifetime will hurt here.** With `ttl_hours` omitted, tokens last for the default of `1` hour. That works when the IdP issues refresh tokens, because the CLI renews silently before expiry. This IdP cannot issue them without `offline_access`, so no silent refresh happens and developers land on the browser login every hour. Raise the value to `8` or `12`. The trade-off is that shorter lifetimes deprovision people faster, while longer ones cause fewer round-trips to the IdP.

**Comment 3: note the rotation form.** `jwt_secret` takes either one string or an array. In an array, the entry at index 0 signs tokens and every entry verifies them.

Suggested revision, shown in the array form:

```yaml
session:
  jwt_secret:
    - ${JWT_SECRET_CURRENT}
    - ${JWT_SECRET_PREVIOUS}
  ttl_hours: 8
```

Here `JWT_SECRET_CURRENT` signs, and tokens signed with either value pass verification.